A person who lost Claude Haiku 4.5 from the chat model selector on October 29, 2026 may wonder where the model can still be used. That removal was limited to chat, Claude Cowork, and Claude Design on Free, Pro, and Max plans. One of the products it left untouched, with Haiku 4.5 still available, is Claude Code.